**Authorship of Claude Tag pull requests**

Claude Tag makes Claude the author of the pull requests it opens, whether the request came from a channel or a DM. GitHub's rule against approving your own pull request therefore binds Claude, and it doesn't bind the person who asked for the change. On a branch that requires one approving review, that requester can approve and merge the pull request alone. Teams that want a second person to check Claude's work before merging need to require the second review in GitHub.